**Q: Our Claude Team artifact lets Contributors upload files. I added a few colleagues as Viewers so they couldn't upload, then set it to "Anyone with the link." That keeps them read-only, doesn't it?**

It doesn't. On Team and Enterprise plans, when an artifact allows Contributors (the access level for changing an artifact's data) to upload files and it's shared with "Anyone with the link," almost anyone signed in to your organization who has the link can upload. That includes people you added as Viewer or Commenter.

Outsiders are treated differently: people outside your organization can't upload as Contributors, and they can't open the files that Contributors upload.